The `prompt.context` hook in Claude Code's agents-md mod decides where each `AGENTS.md` goes in the engine's ordered list of instruction files. A file is placed where a project file of its directory stands: root first, before the first deeper project file, otherwise after the last project file, and before memory. The hook adds nothing at all when it is handed unknown files, which happens when a hook above it has rewritten the `claudeMd` text, the instruction text the engine renders from those files.